# How to Submit a Charter for an MCP Group

These steps take a Model Context Protocol (MCP) working group or interest group from sponsorship to a reviewed charter, the document that describes the group. All of the work happens in the `modelcontextprotocol/modelcontextprotocol` repository on GitHub.

1. **Confirm sponsorship.** A charter can be submitted only for a group that is already sponsored under the MCP "Forming a group" process. If the group has no sponsorship yet, go through that process first.

2. **Start from the template.** Copy `.github/CHARTER_TEMPLATE.mdx` into the charter file and replace its placeholders with the group's own details. For a working group, with `<name>` replaced by the group's name:

   ```bash
   cp .github/CHARTER_TEMPLATE.mdx docs/community/working-groups/<name>.mdx
   ```

   An interest group uses `docs/community/interest-groups/<name>.mdx` as the destination.

3. **Prepare and push.** Once the charter is filled in, run the preparation script, and push after it has run:

   ```bash
   npm run prep
   ```

4. **Open a pull request with three additions.**
   - The charter file itself.
   - A navigation entry in `docs/docs.json`, placed under Working Groups or under Interest Groups to match the kind of group.
   - A line for the group under the "Current groups" list.

5. **Wait for review.** An MCP Core Maintainer reviews the pull request. The "Amending or retiring a group" requirements describe that review.